**The break map in the support-desk as-tool plan**

The break map is a table in the support-desk as-tool plan of the single-agent-loop-kit, an Anthropic GitHub repository. For each kind of break, it lists the eval tasks that would notice it. There are seven kinds: dropped handoff, lost rule, shortcut, wrong pick, unwanted write, lost thread and unhappy path. Where an entry reads "none", the plan treats it as a gap to raise. Under lost thread, for instance, t10 and t17 are listed, with none for diagnostics.